Clicking a button, moving a slider, or opening the whole thing at full screen are all possible with a chart or diagram that Claude has just generated inside a conversation on web or desktop. The person isn't limited to looking at it, and can work with it directly after it appears. This hands-on behavior belongs to custom visuals, a beta feature of Claude chat and Cowork.